Reading a Claude prompt cache entry refreshes it, so what decides whether a request hits is how long ago the previous request arrived. That behavior lets a developer estimate hit rate from request timestamps alone, with no usage logs. After putting the timestamps in order, every request whose distance from its predecessor is no greater than the cache's time to live (TTL) is scored as a hit. This procedure is called simulating the TTL walk.